Ingrid tried to write a shell script that decides whether Claude Code has really finished a task before it stops. Pattern matching on text couldn't capture that judgment.

Claude Code hooks, the handlers that run automatically at set points in a session, come in five types: `command`, `http`, `mcp_tool`, `prompt`, and `agent`. A prompt-based hook (`type: "prompt"`) uses an LLM to evaluate whether to allow or block an action. An agent hook (`type: "agent"`) spawns an agentic verifier with tool access. A prompt hook on the `Stop` event suits Ingrid, and `$ARGUMENTS` stands for the hook input JSON:

```json
{
  "hooks": {
    "Stop": [
      {
        "hooks": [
          {
            "type": "prompt",
            "prompt": "Evaluate if Claude should stop: $ARGUMENTS. Check if all tasks are complete."
          }
        ]
      }
    ]
  }
}
```

Not every event supports every type. `Stop` supports all five.